Some organizations require every person to be individually assigned to Claude, and mailbox features of Claude for Outlook such as triage and search stay off for anyone who has not been. An unassigned user gets request text from "Copy request for your admin", passes it to the Microsoft 365 administrator, and afterwards confirms with "I've been assigned". The setup screen signals this situation with the message "Your admin needs to grant you access".